Whether prompts and outputs might be handled outside AWS depends on when the workspace was created. For a workspace dating from before September 18, 2026, 00:00 UTC, Anthropic might do the processing and storage elsewhere. Apart from that case, Anthropic is still the party handling the content, and it does so on AWS infrastructure. These are the terms for Claude Platform on AWS, with the treatment of content and metadata described in Anthropic's data use policies.